**Why the builder chain includes `setPropagator`**

The `setPropagator` method on the `Sdk::builder()` chain sets the OpenTelemetry propagator, the component that carries trace context in request headers. It appears explicitly in a tracing setup for the Anthropic PHP SDK because OpenTelemetry for PHP, when built in code, does not register a propagator by itself. The value to pass is `TraceContextPropagator::getInstance()`, next to the tracer provider held in `$tracerProvider`.

```php
Sdk::builder()
    ->setTracerProvider($tracerProvider)
    ->setPropagator(TraceContextPropagator::getInstance())
    ->buildAndRegisterGlobal();
```